**Effort and task budgets on Claude Opus 4.7: two separate controls**

Anthropic launched Claude Opus 4.7 on April 16, 2026, as its most capable model at that time for complex reasoning and agentic coding. Pricing carried over from Claude Opus 4.6 unchanged, at $5 / $25 USD per MTok (million tokens). The same release added two controls for long agent runs. They are easy to confuse, and they were enabled in different ways.

The first control was a new level of the effort setting, named `xhigh`. It was placed between `high` and `max` and tuned for agentic and coding tasks that run longer than 30 minutes with token budgets in the millions. A request to Claude Opus 4.7 could use `xhigh` without a beta header.

The second control was the task budget, which launched in beta. A task budget is a token allowance for a whole agentic loop, and it covers thinking, tool calls, tool results, and output. Claude Opus 4.7 sees a running countdown, uses it to prioritize its work, and finishes gracefully as the budget is consumed. The budget is advisory. Requests had to include the `task-budgets-2026-03-13` beta header.

| Claude Opus 4.7 feature, April 16, 2026 | Beta header at release |
|---|---|
| Task budgets | `task-budgets-2026-03-13` |
| `xhigh` effort level | None |
| High-resolution image input | None |

Consider an agent that spends two hours porting a test suite to a new framework. The length of the job matches what `xhigh` was tuned for. A task budget tells Claude Opus 4.7 how many tokens remain while it works through the files. Of those two features, only the task budget called for a header.